**Does `credentials.create` want `vault_id:` as a keyword? I'm copying the style of other calls in the Managed Agents Ruby SDK and want to get the signature right.**

No keyword is used there. When you add a credential to a vault (the Claude Managed Agents store for MCP server credentials), the vault's ID goes first, as a plain positional argument. Two keywords follow it: `display_name`, a label such as "Alice's Slack", and `auth`, a hash describing the credential itself. The method sits in the SDK's beta namespace:

```ruby
credential = client.beta.vaults.credentials.create(
  vault.id,
  display_name: "Alice's Slack",
  auth: {...}
)
```

Replace `{...}` with the credential details, for example a hash with `type: "mcp_oauth"`. You may be remembering `client.beta.vaults.credentials.update`, which does take `vault_id:` as a keyword.